Suppose the maintainer of a Java flashcard generator wants a fallback for the case where a Claude API response property arrives in some shape other than the documented one. He has a class of his own that could hold the data and would rather not walk the JSON manually.

The Anthropic Java SDK can attempt that deserialization. He first fetches the property as a `JsonField`, the raw-value wrapper returned by an underscore-prefixed method such as `_id()`. For a value that isn't the documented type, he calls `asUnknown()` and maps the result through `convert(...)`, passing his class:

```java
import java.util.Optional;
import com.anthropic.core.JsonField;

JsonField<String> id = client.messages().create(params)._id();

Optional<MyClass> myObject = id.asUnknown().map(value -> value.convert(MyClass.class));
```

`MyClass` stands for his custom type, `client` is an `AnthropicClient`, and `params` is a `MessageCreateParams`. The outcome is an `Optional<MyClass>`.